**If a bash command spits out a huge log, the Claude API trims the tool result for me, right?**

It does not. The Claude API leaves tool results untruncated and rejects a request that is oversized. When you implement the bash tool, in which your application runs the commands Claude requests, shortening output before it goes into the `tool_result` block is your job. This Python helper keeps the first 100 lines and notes the total:

```python
def truncate_output(output, max_lines=100):
    lines = output.split("\n")
    if len(lines) > max_lines:
        truncated = "\n".join(lines[:max_lines])
        return f"{truncated}\n\n... Output truncated ({len(lines)} total lines) ..."
    return output
```